**Writers in `BetaManagedAgentsBedrockMemoryActor`**

`BetaManagedAgentsBedrockMemoryActor`, the beta Managed Agents type on Amazon Bedrock that says who wrote a memory version, depends on how the write was made. When the version was written through a memory tool, the writer is a `session_actor`. When the version was written through the API, the writer is the caller, and it is described with the same fields that `created_by` has on a memory store.